Testing citation behavior with known content is easiest when the passages sit right beside the question in the user's turn. On Claude Platform, that layout decides the API. Managed Agents won't accept `search_result` blocks (your text, labeled with a source and a title) in `user.message` events and allows them only inside tool results. Sending them directly in a user message calls for the Messages API.